An engineering director likes that a language model can understand messy prose and images, but she won't let one have the final say on which ads run. Her team's old rules system is predictable, yet someone has to hand-code every clause and hand-label every ad.

The content moderation pipeline in the Claude Cookbook guide "Content policy enforcement with Claude" combines the two. Claude runs in exactly two places and never decides the verdict. The compiler calls Claude once per policy change to turn policy clauses into rules. The extractor calls Claude once per piece of content to read text and image into typed fields. Claude supplies what rules engines lacked: reading policy like a policy person and content like a reviewer. The decision itself comes from a rule engine that uses no model. The guide implements this in Python.